Every time Andrei, a thesis student in genetics, reviews the literature for his gene hits, it takes days of opening papers and hunting for the relevant experiment. He also worries about missing a citation that his committee will know.

Connecting Claude to PubMed addresses both problems. When connected, Claude can access actual papers, extract specific experimental details, and find citations that a researcher might miss. A multi-day literature review becomes a conversation.

Andrei can check the work too. Claude provides reference links to all the articles it mentions, and it identifies specific sections that he can read more deeply himself. Access to research databases comes through connectors, and some connectors are only available using Claude for Desktop. After connecting, he asks Claude about the genes from his analysis and follows the links it returns.